A response from List Compliance Groups, the Claude API's `GET /v1/compliance/groups` endpoint, has three top-level fields. The `data` field is an array of objects, one per group. The `has_more` field is a boolean. The `next_page` field is either a string or null. A 200 response looks like this:

```json
{
  "data": [
    {
      "id": "rbac_group_012rppKaSVsmTo6NqRDXQXNF",
      "created_at": "2025-03-12T18:22:41.123456Z",
      "description": "All members of the engineering organization",
      "name": "Engineering Team",
      "roles": [
        "rbac_role_01SGBg3kEnZrdsVR2QmyJbvD",
        "rbac_role_01HtCd4mFoAseWS3RnzKcwE7"
      ],
      "source_type": "scim",
      "updated_at": "2025-03-14T09:05:17.456789Z"
    }
  ],
  "has_more": true,
  "next_page": "cGFnZV90b2tlbl9leGFtcGxlXzE3MzQ1Njc4OTA="
}
```